Before approving a group subscription, the managing partner of a small consultancy asked a direct question: if staff paste drafts and working notes into Claude, will Anthropic use that material to train its models? For the Claude Team plan, Anthropic's stated answer in its January 28, 2026 update was: "Your data stays private—we don't train Claude on your content by default." The qualifier matters. The commitment describes the default setting for Team plan customers' content, and it is Anthropic's own statement about the plan. The same update described the Team plan's shared workspace, connectors to internal knowledge, centralized admin controls and billing, and Claude Code on every seat, and it directed customers to Anthropic's Help Center for more information.